# Design note: where Claude for Government enforces tenant restrictions

A tenant restriction in Claude for Government splits the work between two parties. The agency states which tenants its network may reach, and Claude for Government enforces that statement.

**The agency's side.** The policy lives in a network appliance: a forward proxy, a secure web gateway, or a comparable device able to inspect and modify HTTPS traffic. For each request it forwards to Claude for Government, the appliance injects `Anthropic-Allowed-Tenant-Ids` with a comma-separated list of tenant IDs as the value.

**Activation.** Claude for Government holds no setting for this feature. A request is subject to the restriction purely because it carries the header. Enforcement therefore begins as soon as injection begins, and it extends only to traffic that goes through the injecting proxy.

**Breadth.** The check does not depend on which client a person picks. Interactive use is covered through the web application (with its tenant and organization admin portals), the desktop application, Claude Code and the Claude for Microsoft 365 add-ins. Programmatic use is covered as well: direct API calls, SCIM directory provisioning, the Compliance API and the Analytics API all face the same comparison.

**Timing.** Sign-in is checked like any other request. Someone who tries to sign in to a tenant outside the allowlist is refused at the sign-in screen and does not have to complete authentication before learning that the account is blocked on that network.